Where an instruction for Claude Code should go depends on who it is for. A preference of your own that should apply in each project you open on your machine goes in the user CLAUDE.md. A convention that teammates should share goes in the file checked into the repository, which is the project CLAUDE.md. CLAUDE.md is the name of the guidance file Claude reads at launch, and user and project are two of its four locations; the remaining two are managed policy and local.